**Q: We tested our MCP client against another team's identity provider and authorization server using an ext-auth extension. Where do those results go, and what should we include?**

Bring them to the Authorization Interest Group of the Model Context Protocol (MCP) as an extension interoperability report. These reports give the results of pairing independent implementations of the ext-auth extensions (github.com/modelcontextprotocol/ext-auth) end to end. One example is running an identity provider (IdP), a client, and an authorization server through the ID-JAG exchange of the Enterprise-Managed Authorization extension. Besides the outcome, the report can cover capability gaps you found in the IdP, the workarounds you used, and input for conformance scenarios. The group discusses them in `#auth-ig` on the MCP Contributors Discord.